**Does the state diagram need a "not ready yet" box?**

A developer at a chess-coaching site sketches the states of a transcript importer: fetched, not ready yet, and gone. The importer reads sessions from staff laptops and from the cloud through the Compliance API, and she plans to send every first 404 to "not ready yet".

That box suits only the cloud side. A remote session can be in `pending`, its provisioning state, and returns `Remote session not found.` until it starts. Local sessions, which run on users' machines, have no `pending` state, so `Local session not found.` has no transient form.

For a local ID, the next step is a lookup in `GET /v1/compliance/apps/sessions/local`, and an ID that no longer appears there leaves the queue. One different local 404 can be temporary: `Local sessions are not available.` concerns the endpoints themselves and does not depend on any session ID.